Repeating a sequence enrollment starts a new run and can enroll the same contacts twice, so automatic retries are ruled out. The prescribed alternative is to tell the seller how each contact fared, whether succeeded, pending, or failed along with the reason, and to offer a rerun limited to the failures, subject to the seller's agreement. In the compose-outreach skill of the partner-built Common Room plugin, Claude gets those outcomes by reading `commonroom_list_action_logs` with the enrollment's `runId`.